**`any` and named-tool values of `tool_choice` leave no opening thinking block**

`any` and a named tool are the two `tool_choice` settings that force a tool call in the Claude API. Under either one, the call is the first thing in the response, and this is one of the causes of a missing thinking block. The recommended replacement has two parts: set `tool_choice` to `auto`, and write in the prompt the circumstances in which Claude should call the tool.